**Q: When I set up the QuickDesign connector in claude.ai, how does it work out the auth details? I only gave it one URL.**

It discovers them automatically. QuickDesign's MCP server uses an OAuth 2.1 flow, and QuickDesign serves an endpoint that describes its authentication:

```
/.well-known/oauth-authorization-server
```

According to the quickdesign skill's MCP reference, the claude.ai custom connector auto-discovers QuickDesign's auth through that endpoint. Your part in the connector form is to paste `https://app.quickdesign.io/api/mcp`, keep the authentication option on its default of OAuth and click Add. The OAuth 2.1 flow then walks you through QuickDesign login and a consent screen, after which `quickdesign_*` tools can be called from your chats.